**`plugin_name` and `status` on plugin directory submission activities**

`plugin_name` and `status` are fields on two different activities in the Claude API compliance feed (`GET /v1/compliance/activities`), both about plugin directory submissions, which are requests to list a plugin in the public plugin directory. `plugin_name` belongs to `platform_plugin_directory_submission_created` and gives the name of the plugin being submitted. `status` belongs to `platform_plugin_directory_submission_updated` and gives the submission's status after the update.